# Timeline: how Satispay adopted Claude Code

This sequence follows Anthropic's case study of Satispay, the Italian payment network.

**2025: a new CTO arrives.** Fabio Rapposelli joined as Chief Technology Officer. He found a team weighted toward earlier-career engineers and a codebase with some legacy services that were hard to maintain. Senior review had become the bottleneck, since it served at once as teaching, quality gate and context transfer.

**Mid-2025: a 30-day evaluation.** Satispay compared Claude Code with another AI coding tool in a structured test on real tickets from its Java and Spring services. Six dimensions were listed in the rubric: code generation quality, refactoring, adherence to internal patterns, multi-file context understanding, test generation and documentation. Claude won everywhere except on IDE integration.

**After the decision: a 30-day rollout.** IT support handled deployment, which reached full coverage 30 days after the decision. Satispay's managed device fleet delivered Claude Code to every engineering laptop, so a new engineer had it on the first day with nothing to configure.

**The update program: 7 months.** Goals on a code update roadmap that the team had set for an 18-month horizon were finished in 7. The pace meant that an external consulting engagement brought in for the work was no longer needed.

**When the case study was written: two pilots running.** In issue-to-PR automation, Claude drafted pull requests from tickets filed by other teams, and engineers owned the review and the merge. Agentic fraud investigation was shifting a workflow tied directly to financial loss from having a human in every step to being agent-led, with people kept in the loop on the decisions that warrant it.